**`granular-scopes.md` in the Zoom plugin**

`granular-scopes.md` is a reference file in the OAuth skill of the partner-built Zoom plugin, kept in Anthropic's knowledge-work-plugins GitHub repository under `partner-built/zoom-plugin/skills/oauth/references/`. It maps Zoom API endpoints to granular OAuth scopes, the permission strings listed for each endpoint. In its Zoom Rooms, Zoom Rooms Account and Zoom Rooms Calendar tables, every scope has four colon-separated parts:

```text
zoom_rooms:<action>:<resource>:<level>
```

The action is `read`, `write`, `update` or `delete`, and the level is `admin` or `master`. One example is `zoom_rooms:read:list_rooms:admin`.